A key added to Claude Code's `managed-settings.json`, or to a file in `managed-settings.d`, can go unused if the machine also receives Claude Code managed settings (the administrator policy for Claude Code) another way. By default, most keys in those files are ignored in that situation. The competing places are the Claude Code configuration profile on macOS and the `Settings` value under `HKLM\SOFTWARE\Policies\ClaudeCode` in the Windows registry. Unless the Claude Desktop on third-party (3P) guide being followed excludes them, the profile or the registry value is where the key belongs.